**Zoom Video SDK, web: how do I list cameras and mics and switch between them?**

Listing and switching happen on two different objects, according to the Zoom plugin's Video SDK for Web reference in anthropics/knowledge-work-plugins. `await ZoomVideo.getDevices()` returns the available devices grouped as `cameras`, `microphones` and `speakers`. The media stream from `client.getMediaStream()` reports which ones are active and switches them by device ID.

```javascript
const devices = await ZoomVideo.getDevices();
console.log('Cameras:', devices.cameras);
console.log('Microphones:', devices.microphones);
console.log('Speakers:', devices.speakers);

const stream = client.getMediaStream();
const activeCamera = stream.getActiveCamera();
const activeMic = stream.getActiveMicrophone();
const activeSpeaker = stream.getActiveSpeaker();

await stream.switchCamera(deviceId);
await stream.switchMicrophone(deviceId);
await stream.switchSpeaker(deviceId);
```

Note that `getMediaStream()` only works after `client.join()` has completed, so the active-device and switch calls belong after joining the session.